A team making a tabletop role-playing game narrator on the Claude API has two wishes that pull apart. One designer wants old story history condensed at the end of each chapter, at a moment the game picks. An engineer would rather never think about timing and have it happen whenever the history gets large.

Claude Platform supports both approaches side by side, as two kinds of compaction, which is the summarizing of older context. With on-demand compaction, the developer decides when the summary is written, which matches the designer's chapter breaks. With threshold compaction (beta, header `compact-2026-01-12`), the API triggers the summary automatically when the conversation reaches a token threshold, which matches the engineer's preference.

The difference lies in who picks the moment. For the automatic route in the Messages API, the engineer adds `{"type": "compact_20260112"}` to `context_management.edits`.